In-transit and at-customer are the two part locations that lose their data when the ERP (NetSuite or Infor M3) cannot be reached during a nonconformance write-up. On-hand figures survive, since the workbook can supply them. For the other two, the fallback is to ask about shipments and to mark both locations unverified until they are confirmed. This handling is part of `ncr-writeup`, the skill in Anthropic's Claude for Manufacturing plugin that writes nonconformance reports.